A clinical informatics analyst wants an AI agent to look up patients, conditions and lab results in a test copy of her hospital's electronic health record (EHR) system. mcp-server-fhir, in the anthropics/healthcare GitHub repository, is built for that kind of access. It is a local MCP server that communicates over stdio and reaches clinical data at any SMART-on-FHIR R4 endpoint. Its README names Epic, Oracle Health (Cerner), MEDITECH, athenahealth, OpenEMR, HAPI and other conformant servers. To sign in, it uses the SMART client_id that her organization has registered with its EHR.

The server's status limits what she should do with it. mcp-server-fhir is experimental and pre-release, intended for evaluation against test/sandbox FHIR servers. It is not validated for clinical use, and its write tools should not be pointed at a production EHR.